**Getting more than 20 memory stores per page on Bedrock**

Twenty is the default ceiling on how many Claude memory stores one list response holds on Amazon Bedrock, and it can be raised as far as 100. A collection larger than the page size has to be read over several requests. The optional query parameter that changes the page size on the beta List Memory Stores (Amazon Bedrock) endpoint is `limit`.

```
GET /anthropic/v1/memory_stores?limit=100
```